**Our deploy template injects AWS keys and nothing else. Will `AnthropicAWS()` in Python start up with that?**

No. A client for Claude Platform on AWS, Anthropic's own service delivered through AWS infrastructure, also needs an AWS region and a workspace ID. You can hand each one over as a constructor argument or through the environment, where the names are `AWS_REGION` and `ANTHROPIC_AWS_WORKSPACE_ID`. The client has no default for either value, so add both to your template:

```bash
export AWS_REGION="<your-region>"
export ANTHROPIC_AWS_WORKSPACE_ID="<your-workspace-id>"
```

```python
from anthropic import AnthropicAWS

client = AnthropicAWS()  # picks up both values from the environment
```

In a language such as Ruby, the constructor route looks like `Anthropic::AWSClient.new(aws_region: "...", workspace_id: "...")`.